Storm alerts from a weather app have stopped sending, and the pager script must put the responder into the emergency team without waiting for an admin to click through settings. The developer needs the exact call for joining and for leaving.

In a Claude Enterprise organization, that team is an RBAC group whose custom role grants the extra access. The Python SDK adds a member like this:

```python
client = anthropic.Anthropic()

member = client.beta.organization.rbac_groups.members.add(
    "rbac_group_01UvWxYzAbCdEfGhIjKlMn", user_id="user_01AbCdEfGh"
)

print(f"user_id: {member.user_id}")
print(f"rbac_group_id: {member.rbac_group_id}")
```

The group ID goes first as a positional argument, and `user_id` is a keyword argument. The result exposes `user_id` and `rbac_group_id`, the two values needed to undo the change. Once the incident is closed, `DELETE /v1/organizations/rbac_groups/{rbac_group_id}/members/{user_id}` removes the membership.